### Notification overflow on the status line row

A Claude Code notification moves to a row below the status line when it doesn't fit beside it. The status line is the custom bar at the bottom of the interface that shows a configured shell script's output, and outside fullscreen rendering it shares its row with notifications. A status line that prints a long string leaves less room on that row, so a notification too wide for the remaining space is shown underneath.